**Q:** `validate_prompts` is absent from some Inference hooks config records. Does absent mean prompts weren't checked?

**A:** Absence doesn't mean off. On the `inference_hooks_config_updated` activity in the Claude Compliance API feed (`GET /v1/compliance/activities`), `validate_prompts` records whether Inference hooks validate prompts and tool calls after the change. When it is off, neither prompts nor tool calls are sent to the organization's endpoint.

On a save of these settings, the field is null or absent when three things all hold: the save left the setting out, prompt validation is on, and the setting is not available to the organization. On the record written when the organization's Inference hooks setting was turned on, which sets `enabled` to false, it is null or absent unless prompt validation was off or file validation was on.